**Getting a complete Claude setup in one step**

Setting up Claude for a particular job could mean configuring skills, connectors to outside services, and sub-agents one piece at a time. Claude offers a shortcut that packages all three together, so the setup is ready when the first conversation begins. That package is called a plugin. No particular subscription tier is needed, since every Claude plan includes plugins, and their purpose is to fit Claude to a specific role, team, and company.